**What fields are in one of these Agent Proxy "checks"? Is it just the hostname?**

It holds more than the hostname. A check is the description of a request that the self-hosted Agent Proxy for Claude Code sends to Anthropic before forwarding the request. For a check on a single request, the request details include the method, scheme, host, port, path, and content length, and that list isn't complete, because other details go along too. The check also carries a random request ID and the features the proxy supports. Beyond those details, a check by default includes the query string and header values, and it carries the session's credential in a separate field. Today, request and response bodies aren't part of it.